**Approval gates in the lead-triage skill**

Anthropic's Small Business plugin, kept in the GitHub repository anthropics/knowledge-work-plugins, includes a skill called lead-triage. The skill is a file of instructions for Claude: it scores inbound HubSpot leads, ranks the ones worth a call, drafts follow-up emails and proposes calendar times. Five rules, called approval gates, limit what Claude may do along the way.

Two gates concern actions that reach outside the conversation. The email rule has no exception: Claude is told never to send a message. It writes drafts only, and the business owner sends them from their own inbox. The calendar rule is conditional: no event is created until the user has approved it.

A third gate protects the CRM record. HubSpot contacts carry a lifecycle stage, such as `Lead` or `Customer`, and a lead status, which can be `Unqualified`. Claude is instructed to leave the stage alone and not to mark anyone Unqualified unless the owner explicitly asks for that change.

The last two gates govern what appears in the list. Contacts whose lifecycle stage is `Customer` or `Evangelist` are never to be included. When no lead at all matches the skill's filter, Claude is to explain why and offer to check which lifecycle stages are in use. Fabricating a list to fill the gap is forbidden.

The gates differ in whether the owner can open them. Approval permits a calendar event, and an explicit request permits a stage change or an Unqualified mark. The rules on sending email and on excluding `Customer` and `Evangelist` contacts are written with no such condition.